# Troubleshooting: a Remove User call to the Claude API fails

**Symptom.** A request to `DELETE /v1/organizations/users/{user_id}`, the Claude API endpoint that removes a member from the organization, returns an error status instead of 200.

**Where to look first.** Open the response body and find `error.details.error_code`. The Remove User endpoint puts its own specific error codes in that field. A failure may also be one of the general HTTP errors that any method of the Claude API can return, so not every failed removal matches an entry below.

**Status 400, code `cannot_remove_last_member`.** The user named in the URL is the only member the organization has. The fix is to add another member to the organization first and then remove this one.

**Status 409, code `concurrent_membership_change`.** A different change to the organization's members is still in progress. Send the same request again once that other change completes.

**Status 403.** Two codes specific to this endpoint arrive with status 403: `api_key_requester_unconfirmed` and `sandbox_egress_restricted`. Because they share a status, the status line alone cannot tell them apart. Read `error.details.error_code` to learn which of the two occurred.

The 400 and 409 cases call for different responses. With `concurrent_membership_change`, the obstacle is someone else's unfinished change, and a later retry is the remedy. With `cannot_remove_last_member`, the obstacle is the membership itself, and the remedy is adding a second member before trying the removal again.